**Q: I need to classify 250,000 support tickets with Claude. Can the whole set go into one submission to the Message Batches API?**

No, that exceeds what one batch can hold. The Message Batches API, which processes Messages API requests asynchronously, accepts up to 100,000 requests or 256 MB in a single batch. With one ticket per request, 250,000 tickets need at least three batches on count alone.

Check the size as well as the count. If the requests are large, for example because each one carries a long ticket thread, a batch can reach 256 MB before it reaches 100,000 requests. In that case, split the work into more batches so that each stays within both limits.